**Got "not carried over to the sessions Remote Control starts". Fix?**

Reorder your command. Claude Code prints this error when a global flag that would restrict or configure the sessions sits before the `remote-control` verb, where it can't reach them. Remove that flag from before the verb, then pass Remote Control's own options after it.

For a settings file, the change looks like this:

```bash
# Refused
claude --settings ./rc-settings.json remote-control

# Correct position
claude remote-control --settings ./rc-settings.json
```

What goes after the verb must be one of Remote Control's own options, so check the list before you move a flag there:

```bash
claude remote-control --help
```